Two teams at a retailer want one number for "everything Claude Code sent as input," cached portions included. One team exports traces and events, and the other exports only metrics, so they assume they can't agree on a formula.

Claude Code's plain input counts exclude prompt cache reads and writes, but its OpenTelemetry data offers three routes to the inclusive total. The simplest is to read `gen_ai.usage.input_tokens` from the `claude_code.llm_request` span, which requires Claude Code v2.1.331 or later. The second works from that span or from the `api_request` event:

```text
input_tokens + cache_read_tokens + cache_creation_tokens
```

The metrics-only team uses the third route and adds the `"input"`, `"cacheRead"`, and `"cacheCreation"` types of the `claude_code.token.usage` metric. Each route gives the input total including cache reads and writes, which is what the OpenTelemetry GenAI semantic conventions recommend.